**Q: How do I switch on in-message tool definitions from the Anthropic Python SDK? I can't find a flag for it.**

The switch is a beta header, `inline-tools-2026-09-15`. Pass it in `betas` on `client.beta.messages.create`:

```python
client = anthropic.Anthropic()

response = client.beta.messages.create(
    model="claude-opus-5-6",
    max_tokens=1024,
    betas=["inline-tools-2026-09-15"],
    tools=tools,        # your tool list
    messages=messages,  # your conversation
)
```

With that header, a `tool_addition` block in a `role: "system"` message can carry a full tool definition. The same header lets you add and remove tools by reference (by name), so leave out `mid-conversation-tool-changes-2026-07-01`; it isn't needed alongside.

Check your platform first. The Claude API, Claude Platform on AWS, Claude Models on Google Cloud (Anthropic managed) and Microsoft Foundry accept `inline-tools-2026-09-15`. The model must be one that supports mid-conversation system messages, as `claude-opus-5-6` does.